Browser Use is a plugin in the Claude plugin marketplace, listed at claude.com/marketplace/plugins/browser-use. What it adds to Claude is a real browser, and two kinds of browser can fill that role. One is the user's own Chrome. The other is a Browser Use Cloud browser. The listing puts it in one line: "Give Claude a real browser — your Chrome or a Browser Use Cloud browser."